Posting a growth report to Slack writes something outside the conversation, so it needs the business owner's explicit yes. That approval is collected through one offer, made after the report is presented, to either save it as a file or share it in Slack. A yes means Claude does it; a no or silence means Claude continues without raising the question again. The rule is Step 7, "Offer to save, once," of growth-pulse, a skill in the Small Business plugin from Anthropic.